`phone:master`, the classic Zoom OAuth scope for viewing and managing all sub accounts' Zoom Phone information, reaches SMS and fax APIs. The Zoom plugin for Claude lists "Get user's SMS sessions", "Get SMS session details" and "Sync SMS by session ID", along with "List opt statuses of phone numbers assigned to SMS campaign" and "Update opt statuses of phone numbers assigned to SMS campaign". Fax entries include "Upload fax file" and "Send fax". Two usage reports are included too: "Get fax charges usage report" and "Get SMS/MMS charges usage report".